**Is there a way to stop resending my whole chat history to Claude on every call?**

Yes, with message threads, a beta feature of the Claude Messages API. A message thread holds a conversation on the server for a short while. Your first request carries everything: the full conversation, the system prompt and the tools. After that, each request carries just the new messages and the `id` of the previous response. The API uses that `id` to reassemble the conversation on its side and then calls the model with it.

Requests opt in through the `thread` parameter and the beta header `message-threads-2026-08-12`. Since the server copy is temporary, your application should still keep every message itself.